**Q: Hi! I'm customizing Claude Code for my team and wondered whether a hook can name a session for us. Also, did plugin output styles get anything new around the same time?**

Yes to both, and both came in Claude Code 2.1.94. That release added `hookSpecificOutput.sessionTitle` to `UserPromptSubmit` hooks, and its purpose is setting the session title. `UserPromptSubmit` is the hook type that gained the field, so use that one. For plugin output styles, 2.1.94 added support for a frontmatter field named `keep-coding-instructions`. Frontmatter is the block of metadata at the top of a file.